**Printing a log of everything a session has recorded**

How do you get a line-by-line record of a Claude Managed Agents (beta) session once the agent has done its work? An event stream cannot supply it, because a stream delivers only events emitted after it opens. Ask for the history instead, then loop over the returned collection and print each event's type next to its `processed_at` value. The Python SDK method for this is `client.beta.sessions.events.list`, and the collection is `events.data`.

```python
events = client.beta.sessions.events.list(session.id)

for event in events.data:
    print(f"[{event.type}] {event.processed_at}")
```